**Q:** Any numbers on Ramp and Claude Code?

**A:** Anthropic's October 6, 2025 article on code performance, "Optimize code performance quickly," says that Ramp uses Claude Code, Anthropic's agentic terminal coding tool, to accelerate delivery across hundreds of services. The article reported three results for Ramp:

- 1M+ lines of AI-suggested code in 30 days
- An 80% reduction in incident triage time
- 50% weekly active usage across engineering teams

These figures describe code volume, incident triage, and adoption among Ramp's engineers, as Anthropic reported them at the time of publication.